**I read that `sandbox.credentials` works in any Claude Code settings file, so I added `mask` entries to our project's `.claude/settings.json`. They should apply for everyone, yes?**

Not those entries. The `sandbox.credentials` object, which declares files and variables to protect from sandboxed commands, can indeed sit in user, project, local, or managed settings. Some parts of it have a narrower reach, though. Claude Code honors `mask` entries, `allowPlaintextInject`, `awsPairs`, and `sigv4` only when they come from user settings (`~/.claude/settings.json`), managed settings, or the `--settings` flag.

Move the `mask` entries to one of those three places. The `preset` key, which controls the common credential locations hidden by default, has a scope of its own: user or managed settings.